**Two IDs confuse me: `sesn_...` and `sevt_...`. Which goes where when I answer a paused tool call in Python?**

With the Python SDK for Claude Managed Agents (beta), the session ID (`sesn_...`) is the first argument of `client.beta.sessions.events.send`. The ID of the tool-use event (`sevt_...`) goes inside the confirmation as `tool_use_id`:

```python
client.beta.sessions.events.send(
    "sesn_011CZkZAtmR3yMPDzynEDxu7",
    events=[
        {
            "type": "user.tool_confirmation",
            "tool_use_id": "sevt_011CZkZcNqT9bT4Xuw6Zr3Mo",
            "result": "deny",
            "deny_message": "Use the staging project.",
        },
    ],
)
```

That example rejects the call and tells the agent why. For an approval, send the same event with `"result": "allow"` and leave out `deny_message`. The event you answer must have `evaluated_permission` equal to `ask`, or the API returns a 400 error.